Who gets to see a failure on an MCP server depends on how it is reported. One route delivers it to the model, inside a tool result that carries `isError: true`. The other route sends a JSON-RPC error response that stays with the client application and is never shown to the model. Anthropic's mcp-builder skill, in its SDK v2 guide for Node/TypeScript servers, calls the first kind a tool error and the second a protocol error.